**I accepted the BAA in the Claude Console for Claude Platform on AWS, and no email ever came. Where do I get a copy for our files?**

Download it from the **HIPAA compliance** card in the Claude Console. Ordinarily, Anthropic sends a record of your acceptance of the Business Associate Agreement (BAA) to the email address entered when the account was set up, so look in that mailbox first, as it may not be yours.

One known exception can explain the silence. If any workspace in the organization has a customer-managed encryption key (CMEK, which on this platform means an AWS KMS key attached to the workspace), Anthropic might not email the record. A single workspace with such a key is enough, and the download from the card takes the place of the email.